For a grant-application screening tool, a developer drew a progress bar with one segment per stage, filled strictly left to right. It waits for every segment before closing, and one finished job left it hanging.

The tool uses dynamic workflows in Claude Managed Agents (beta, header `managed-agents-2026-04-01`). The `phases` list on `workflow_run.created` holds the phases the workflow declares, and it can be empty. Today the list has all of a run's phases, which run one at a time in list order, each at most once. The API doesn't promise that behavior.

A sound progress display accepts three situations: several phases open together, a started phase that is missing from the list, and listed phases that never start. The last can happen even in a run that completes, and no event is sent for such phases. The bar should close on `workflow_run.status_ended`.